An electrician finished rewiring a dental clinic's back office on the 27th, but by the 31st no bill had arrived. Grace, the clinic's bookkeeper, needs the cost to appear in the month when the work was done. The journal-entry-prep skill in Anthropic's finance plugin (anthropics/knowledge-work-plugins) calls the answer an accounts payable accrual, an entry that records goods or services received but not yet invoiced at period end. The typical entry it describes has two sides:

- Debit: an expense account, or capitalize the cost if it is asset-qualifying
- Credit: accrued liabilities

Grace therefore first decides whether the rewiring is an ordinary expense or qualifies as an asset, puts the debit accordingly, and credits accrued liabilities in either case. The skill does not give financial advice and says a qualified financial professional should review the entry before it is posted.